**Q: I've just started building Enterprise Managed Auth for our MCP server and we don't have a Claude organization yet. Can I test anything now?**

Yes. Point Okta's Cross App Access sandbox, at https://xaa.dev, at your authorization server. It tests two things with no Claude organization involved: the JWT bearer grant and metadata discovery. The grant is how Claude trades an identity assertion, a signed JWT, for an access token when Enterprise Managed Auth auto-connects an organization's users to your connector.

The sandbox is meant for use while you develop. Afterward, test end to end from a Claude organization on a Team or Enterprise plan, signed in as an Owner or Primary Owner.